Sending Claude just the useful parts of a large document takes three pieces of machinery. Documents have to be preprocessed and cut into chunks, something has to search those chunks for relevant ones, and the application has to choose intelligently which chunks actually go into the prompt. Together, these three make up the key components of Retrieval Augmented Generation (RAG).